How does a hotel chain's shift-announcement tool get every Claude Enterprise team along with the people in it? Its developer first guessed at a URL with the organization's UUID in it, copying the roles path `/v1/compliance/organizations/{org_uuid}/roles`.

The groups path in the Compliance API has no organization UUID, and enumeration takes two steps. The first call lists the groups. The second runs once for each `rbac_group_...` ID returned and fetches that group's members.

```bash
curl --fail-with-body -sS -G \
  "https://api.anthropic.com/v1/compliance/groups" \
  -H "x-api-key: $ANTHROPIC_COMPLIANCE_ACCESS_KEY" \
  -H "anthropic-version: 2026-10-21"

curl --fail-with-body -sS -G \
  "https://api.anthropic.com/v1/compliance/groups/rbac_group_01P9qRsTuVwXyZa2BcDeFgHjK/members" \
  -H "x-api-key: $ANTHROPIC_COMPLIANCE_ACCESS_KEY" \
  -H "anthropic-version: 2026-10-21"
```

Both requests carry a Compliance Access Key in `x-api-key`. That key needs `read:compliance_org_data` for the first step and `read:compliance_user_data` for the second. Both responses are paginated, so the tool passes `next_page` back as `page` while `has_more` is `true`.